**Decision guide: matching a request to a skill in the Pulumi plugin for Claude**

The Pulumi plugin for Claude includes `cloudformation-to-pulumi`, `package-usage`, `provider-upgrade`, `pulumi-arm-to-pulumi`, `pulumi-automation-api` and `pulumi-best-practices`. The questions below show when three of them are the right match.

**Is the starting point AWS CloudFormation?** If the user wants to move from CloudFormation to Pulumi, or has a CloudFormation (CFN) template to convert, the match is `cloudformation-to-pulumi`. Both stacks and templates are valid inputs. The skill converts, migrates or imports them, and the result is a Pulumi program.

**Does a provider need a newer version?** A request to upgrade or update a Pulumi provider belongs to `provider-upgrade`, which works with any Pulumi provider. Its job has two parts: making the upgrade and reconciling the diff that the upgrade produces. The skill also applies when the update is made by editing a file such as `package.json`, `requirements.txt` or `pyproject.toml`.

**Should Pulumi be driven from code?** The `pulumi-automation-api` skill is meant for a user who asks how to do any of the following:

- run Pulumi programmatically;
- embed Pulumi in an application;
- orchestrate multiple stacks in code;
- build a self-service infrastructure portal.

When the answer to all three questions is no, the included skills still to consider are `package-usage`, `pulumi-arm-to-pulumi` and `pulumi-best-practices`.